**We confirmed the unified HIPAA configuration five minutes ago. Can I switch on cloud sessions right away? I assume anything already running got shut down.**

Hold off: wait one hour after applying the unified HIPAA configuration to your Claude Enterprise organization before you turn on any cloud feature. You can check which features are on in the meantime.

Running work wasn't shut down. Sessions and scheduled runs that started before you applied the configuration, or just after, aren't stopped, and they can keep the network access they had earlier.